Before creating any folders, Chloe, a solo developer, wants to know how much scaffolding her new Claude Code plugin skill needs. It will include a long guide and one sample script, but no checking tools.

Plugin-dev's skill-development skill describes three layouts. A minimal skill is SKILL.md alone, suited to simple knowledge with no complex resources. A standard skill adds references/ and examples/; it is the recommended layout and fits most plugin skills with detailed documentation. A complete skill also adds scripts/, for complex domains with validation utilities.

Chloe's case matches the standard layout:

```
skill-name/
├── SKILL.md
├── references/
│   └── detailed-guide.md
└── examples/
    └── working-example.sh
```

If she later writes a validator such as `validate.sh`, it would go in a scripts/ folder and the skill would match the complete layout.